**Two parts of an answer run together**

Kenji renders live replies from Claude Managed Agents (beta) in a terminal app. He appends every fragment to one string, and separate parts of the message get jammed together.

Each `event_delta`, received after opting in with `event_deltas[]`, says where its fragment belongs. Its `delta` has `type: "content_delta"`, a `content` text block and an optional `index`. The block is a partial element of the `agent.message` content array, in the same shape the final buffered event carries. When the index is new, the client inserts the content as that entry; otherwise it appends to the existing entry.

In plain Python, for a delta that includes `index`, with `entries` as his dictionary for one preview:

```python
d = event["delta"]
i = d["index"]
if i not in entries:
    entries[i] = d["content"]
else:
    entries[i]["text"] += d["content"]["text"]
```

Deltas are best-effort, so the buffered event's content replaces this preview.